**Q: I often have to walk colleagues through code and the occasional formula. What goes into the video that the Scrimba plugin for Claude produces, and where does it get rendered?**

The part of the Explain by Scrimba plugin that makes the video is the component named `explain`. It creates what the plugin's Claude marketplace listing calls a Scrimba video explainer, an instantly generated video that is rendered live on scrimba.com. As described there, the video has narration, animations, mermaid diagrams, LaTeX maths and precisely composed code walkthroughs. For your case, the code walkthroughs cover the code, and the LaTeX maths covers the formulas.